**Where a plugin's tokens must not appear**

There are several places where a credential for an MCP (Model Context Protocol) server does not belong: written literally into a header, in a git commit, in documentation, in the plugin's own files, or in logs. Sensitive headers should not be logged either, and plain HTTP should not stand in for HTTPS. A literal value such as the following is marked "NEVER!":

```json
"Authorization": "Bearer sk-abc123..."
```

Claude Code plugin developers find these prohibitions under "DON'T" in the authentication reference of plugin-dev's mcp-integration skill.